A site reliability engineer edits the file for an agent that already exists on AWS, changing the identity it runs under. He applies the file again, and the tool refuses the change.

That refusal is intended behavior in the Anthropic CLI (`ant`). Version 2.15.0 (2026-12-01) let `ant apply` manage Claude Managed Agents and memory stores on Amazon Bedrock when `--bedrock-region` is in use. In that support, two fields were sent only on create:

- an agent's `execution_identity`
- a memory store's `backend`

`ant apply` refused a change to either one. It could still create, update and archive agents and memory stores on Amazon Bedrock, but an update couldn't alter these two fields. The engineer therefore settles on both values before the apply that creates the agent or the memory store.